**Q: I need to compare batch against priority spend, and separately see what fast mode costs us. Which dimensions do that in the Claude analytics API?**

Use `service_tier` and `speed` on the beta Get Cost By Dimension endpoint. `group.service_tier` is the tier the usage was served at: `batch`, `flex`, `flex_discount`, `priority`, `priority_on_demand` or `standard`. Usage with no tier, such as code execution, shows null. `group.speed` is the inference speed mode, `fast` or `standard`. Each stays null unless it is in `group_by[]`.

```bash
curl -G https://api.anthropic.com/v1/organizations/analytics/cost \
    -H 'anthropic-version: 2026-10-21' \
    -H 'anthropic-beta: analytics-usage-cost-2026-08-24' \
    -H "Authorization: Bearer $ANTHROPIC_API_KEY" \
    -d 'starting_at=2026-09-01T00:00:00Z' \
    -d 'group_by[]=speed'
```

Swap in `group_by[]=service_tier` for the tier comparison. Both fields use the word `standard`, so label them clearly.